People reading one another's memories is a possible outcome of upgrading self-hosted Claude Managed Agents to 0.20.0 with an unreviewed custom authorization service, meaning a policy engine used instead of the built-in roles. A rule that matches actions by pattern can grant more than intended under the release's renamed and split actions. The memory exposure comes from a rule permitting every `list` action. To keep access the same, check all pattern-matching rules while the servers still run the old release.